**Whiteboarding Claude Managed Agents for my architecture review. I drew the agent config and the environment both pointing into one box labelled "runtime". Correct?**

Split that box in two. The Agent config feeds Anthropic's orchestration layer, which is where the agent loop runs. That loop is Claude plus the tool calls it makes. The Environment is a separate input: it is a template used to provision the Container, the workspace where tools execute.

Your corrected drawing has two inputs and two destinations. Agent points to the orchestration layer, Environment points to the Container, and a third arrow labelled "tool calls" runs from the orchestration layer down to the Container. The loop itself does not run in the Container; it only acts on it through those calls.